Precise citations are something Claude can add to a legal summary when prompted to do so. A prompt can ask for accurate citations covering all the legal points that the summary references. Legal professionals then have an easier time reviewing and verifying the summarized information. This matters because proper attribution and citation are crucial to a legal summary's credibility and to its compliance with legal standards.